A release manager has merged the latest changes and written down the merge commit's hash. Now she wants to mark that commit with a version label, and she is unsure how to name the label and which command to run.

She is releasing validate-plugins, the GitHub Action in anthropics/claude-plugins-community that checks Claude plugin marketplace repositories in CI. Its RELEASING.md file gives the command:

```
git tag -a validate-plugins/vX.Y.Z -m "..." <SHA> && git push origin --tags
```

The `-a` flag makes an annotated tag, and the name follows the pattern `validate-plugins/vX.Y.Z`, with the version number in place of `X.Y.Z`. The `-m` flag carries the tag message. `<SHA>` is the merge commit on `main`, noted with `git rev-parse HEAD`. The second half pushes the tags to `origin`. The tag is for human reference only, since consuming workflows pin the commit SHA.